**When a skill may look across matters (product-legal plugin)**

Comparing liability-cap positions over the last five vendor matters means reading from several client engagement folders at once. In Anthropic's claude-for-legal product-legal plugin, the matter-workspace skill allows that under two conditions: a practice-level setting must be `on`, and the user must explicitly request the cross-matter view. Absent such a request, a skill still loads just the active matter, even with the setting enabled. The setting in question is the `Cross-matter context:` flag in the practice-level CLAUDE.md.